When a user is configuring `doca_aes_gcm_task_encrypt` or its counterpart `_task_decrypt`, or is querying `doca_aes_gcm_cap_*`, that user is doing hands-on DOCA AES-GCM work. Such work can take place on either of two kinds of hardware: a BlueField DPU or a ConnectX NIC. The Claude marketplace's NVIDIA DOCA plugin has a skill intended for this situation, and its name is doca-aes-gcm.